Haloo scans hundreds of millions of records across live global trademark registries, according to its Haloo Trademark Clearance listing in the Claude marketplace. The listing says that the scan uses 62 retrieval algorithms. Those algorithms identify five kinds of conflict between the searched mark and the registry records: identical, phonetic, visual, conceptual, and related.